**Glossary: five terms for environment variable secrets in Managed Agents vaults**

These entries cover vaults in Claude Managed Agents (beta, header `managed-agents-2026-04-01`). A vault is the collection of credentials tied to one end user.

**Credential key.** This field identifies a credential inside its vault: `secret_name` for `environment_variable` credentials and `mcp_server_url` for MCP credentials. No two active credentials in one vault may share a key, and creating a duplicate returns a 409. One vault holds up to 20 credentials.

**Placeholder.** The sandbox stores this opaque string in place of an `environment_variable` secret. Any code that reads the variable gets the placeholder and never the real value.

**Egress substitution.** The placeholder is replaced with the real secret as a request leaves the sandbox. The mechanism works for clients that put the value, unmodified, into an outbound request, in a location the credential enables. Self-hosted sandboxes don't yet support this credential type.

**`allowed_hosts`.** This array inside the credential's `networking` object answers the question "for which destinations?" by listing the hosts the secret is substituted for.

**`injection_location`.** This optional object sits beside `networking` and answers "in which part of the request?" through two booleans, `header` and `body`. It operates independently of `allowed_hosts`. The Java and PHP SDKs name it `injectionLocation`, and the C# and Go SDKs name it `InjectionLocation`.

The last two terms explain a symptom that developers often find in third-party logs. If a service receives the placeholder text itself, either the destination is missing from `allowed_hosts` or the placeholder sat in a request location that `injection_location` disables. A placeholder in a disabled location isn't removed from the request; it travels to the third party unchanged.